**Q: I've run plenty of incidents, and automated status updates worry me. How often does claude-tag-oncall post them, where do its facts come from, and does it message customers?**

The `incident-sitrep` skill posts its situation reports in two ways. When someone asks, it answers in the thread. On a schedule, it posts top-level in the incident channel at a sparse cadence, hourly or slower, until the incident is resolved. Its facts come only from the people in the channel and from Claude's own reads. As for other audiences, the claude-tag-oncall plugin produces customer, exec and support versions for a person to review and send, so a human does the sending.